**200 from Delete project. Safe to record that zero remote sessions are left?**

No. For a claude.ai project in the new projects experience, the Compliance API's Delete project endpoint is meant to remove the project together with its remote sessions, its attachments, and the memory that Claude keeps for it, and a running session stops. Even so, some of the project's remote sessions can remain afterward.

Read the 200 as confirmation that the project is gone, and nothing broader. If your tooling keeps a record of the result, have it say that the project was deleted, not that every remote session was. The endpoint is available only to Claude Enterprise organizations and requires a Compliance Access Key that has the `delete:compliance_user_data` scope.